`param.Null[string]()` sends JSON `null` in place of an optional string, and `param.NullStruct[Point]()` sends it in place of a struct. Neither is the same as omission in the Anthropic Go SDK. A field tagged `omitzero` that holds its zero value, like `Origin: anthropic.Origin{}`, does not appear in the Claude API request at all. The types shown are illustrative.

```go
p := anthropic.ExampleParams{
	ID:     "id_xxx",
	Origin: anthropic.Origin{}, // omitted
}
p.Name = param.Null[string]()       // null
p.Point = param.NullStruct[Point]() // null
```